**What does a schema mismatch look like on the wire when I'm using message threads with strict tools?**

It's rare, and on models later than Claude 5.5 it can show up in two forms. The response can stop with `schema_enforcement_failed`, or, if a stream has already delivered part of a strict tool call, the stream can stop with an `error` event. Handle both identically on a Claude API message thread (beta, header `message-threads-2026-08-12`): execute none of that response's tool calls and don't continue the thread. That holds even when the API stored the response. Recover by sending a new create request that leaves the response out and ends with your last message.